**Q: For PDFs, will Claude's citations tell me where on the page the passage sits? I'd like to point reviewers straight at it.**

Not on their own. A limitation of PDF citations in the Claude API is that the location they return is only page numbers. These citations have the type `page_location` and identify pages through `start_page_number` and `end_page_number`.

The citation does include `cited_text`, the passage quoted from the PDF. To draw attention to that passage, use a third-party library to match the cited text against the contents of the cited pages. PyMuPDF is one such library for Python. Have your code handle the case where the search finds no match on a page.